**Q: Are businesses really running agents on multi-step processes yet, or is it still simple one-off tasks? And what does that mean for going to production?**

Many already are. The survey in the 2026 State of AI Agents Report found that more than half of businesses already used AI agents to handle complex, multi-step workflows, with customer service resolution and employee onboarding given as examples. On production, the report notes that these workflows often involve sensitive customer data, proprietary business logic and access to internal systems. For that reason it calls trusted, secure AI technology essential for production deployment. The report cites the survey result as matching Anthropic's 2025 Economic Index, which showed usage shifting toward full task handoff.